Priya is a graduate student whose laptop has started running slowly in the middle of thesis season. She also has a loose worry about how to protect her identity online, and she has no suspicious message to check, only general questions.

Scam checking is not the only job of the Norton plugin for Claude. According to Norton's listing in the Claude marketplace, users can also ask everyday questions in four areas: security, privacy, identity protection, and device performance. Priya's slow laptop falls under device performance, and her other worry falls under identity protection. After adding the plugin, she types those questions into the same Claude chat that she already uses, since Norton describes the answers as arriving "right where you're already chatting". Norton calls them trusted answers; that description is the company's own.